**How do I get page 2 of a skill's versions?**

*New to this API. I tried thinking of `page` as a number, like page=2, when listing skill versions. How does paging work here?*

The `page` query parameter on the Claude API's `GET /v1/skills/{skill_id}/versions` is an optional string, and what goes in it is a token rather than a page number. Make the first request without `page`. Read `next_page` from the response, then send that value on the following call:

```bash
curl "https://api.anthropic.com/v1/skills/$SKILL_ID/versions?page=$NEXT_PAGE" \
    -H 'anthropic-version: 2026-10-21' \
    -H "Authorization: Bearer $ANTHROPIC_API_KEY"
```

Here `$NEXT_PAGE` holds the token from the previous response. Repeat with each new token, and stop when `next_page` comes back as `null`, which signals that no results remain.